**Clicking a button and choosing an option in a mod test**

*Claude Code mod test. Pane has a `Button` and a `Select`. How do I trigger each?*

Mount the pane with `$.ui.mount`, which draws it through your `ui.render` hook, then use two methods on the handle it returns. `press` takes the key of a `Button` and presses it. `select` takes the key of a `Select` along with the value of the option you want picked.

```typescript
// PANE holds what Claude Code passes to ui.render for this pane
const ui = await $.ui.mount({ ...PANE, surface: 'terminal' })

await ui.press({ key: 'more' })
await ui.select({ key: 'size', value: 'large' })
```

The first call presses the `Button` whose key is `more`. The second finds the `Select` keyed `size` and chooses its option with the value `large`.